Anthropic Human Review can be turned off for Anthropic-managed storage on Claude Platform, and that choice is one of two options in Enterprise Data Controls (the other is a customer-managed key). Turning it off can turn on Access Transparency. On Anthropic-managed storage, Safety Cases, the flagged cases that automated safety monitoring finds, are reviewed by a small, specialized team at Anthropic or by the organization's own team. Under Enterprise Frontier Safeguards (EFS, beta), Anthropic Human Review is always off.